Formatting code after every edit and blocking a particular command are needs that allow no exceptions. In Claude Code, requirements of that kind call for a hook. Writing them into an output style, the instruction set that shapes Claude's role, tone, and response format, falls short, because a style only instructs Claude and offers no guarantee that an action always or never takes place.